# Post-incident review: a shared retry queue that lost turns

**System.** A translation service calls `claude-opus-5-6` on the Claude API with Resumable Messages (beta, header `resumption-2026-10-08`), which returns a token for continuing a paused turn. Urgent jobs use `/v1/messages`, and bulk jobs use the Message Batches API. All unfinished work went into one queue, which was drained into a new batch once a day.

**Finding 1: paused turns crossed endpoints.** Turns that paused on `/v1/messages` were resumed in a batch, and some failed with `resumption_token_unusable`. A move between the two endpoints, in either direction, might fail this way. Urgent jobs that set `speed` or `fallbacks` had no chance, because such turns can't move to a batch.
*Action:* record the endpoint with each token and resume there.

**Finding 2: refusal tokens were sent to the wrong place.** Some refusals on `/v1/messages` returned an `available_on_other_model` token. The queue put these into the daily batch, which doesn't accept them.
*Action:* route that token type to `/v1/messages`.

**Finding 3: the queue expected a token on every unfinished batch result.** A batch request can stop early with none, and a batch refusal never has one.
*Action:* handle tokenless results on a separate path.

**Finding 4: the daily schedule outlasted tokens.** The team counted 24 hours from the end of the batch. The lifetime actually runs from the completion of the individual response, so little time may remain when a batch ends.
*Action:* create the follow-up batch once results are in hand. A token needs to be valid only at that batch's creation, so the batch's own running time isn't a concern.